A custom role's `id`, for example `rbac_role_01CdEfGhIjKlMnOpQrStUv`, is the value to store when code needs a lasting reference to that role in a Claude Enterprise organization. The Admin API supplies the name separately, in `display_name`, which can be read again in the Python SDK:

```python
import anthropic

client = anthropic.Anthropic()

role = client.beta.organization.rbac_roles.retrieve("rbac_role_01CdEfGhIjKlMnOpQrStUv")
print(role.display_name)
```

For a role that Anthropic provisioned, this name can differ from the label in claude.ai, and Anthropic might change it.